**Q: Budget is tight on this matter. With a thorough chart from the claude-for-legal plugin, I assume we can skip the teardown and the technical expert?**

That assumption doesn't hold. The `/claim-chart` skill in Anthropic's claude-for-legal `litigation-legal` plugin states that it does not substitute for expert analysis. It names four things specifically: source code review, teardowns, technical experts and damages experts. The skill treats these as separate work products that the chart "routes to, not replaces." The chart maps the elements of a patent claim or civil cause of action against the available evidence and lists where support is missing. If proving an element depends on examining source code or taking a product apart, that work still has to be done separately from the chart.